The MCP Tool Annotations Interest Group reviews SEPs that propose new or modified tool annotations and provides feedback on them. A SEP is a proposal in the process used to change the Model Context Protocol (MCP) specification. The themes named for this review include trust/sensitivity, agency and model preferences, and the list is open to others. The group's feedback is advisory, since it makes recommendations rather than binding decisions.